**My customer is halfway through the Azure CMEK guide and stuck at a part headed "In Claude." They're asking for a Claude Console login, or Anthropic's support address. What do I tell them?**

Tell them to skip that part. When a customer creates a customer-managed encryption key (CMEK) for your platform under Enterprise Frontier Safeguards (EFS), they do only the work in their own cloud account. The parts headed "In Claude," and anything else that involves the Claude Console, are handled by you, the company that registers the key with Anthropic.

Questions come to you as well: wherever the guide says to contact Anthropic, the customer contacts your company instead. The same split holds for the AWS KMS, Google Cloud KMS and Azure Key Vault guides.